**A clean exit can hide a missing MCP server**

A `claude -p` run that finishes without failure may still have gone without one of its MCP servers. Claude Code checks every `--mcp-config` entry at startup and drops the invalid ones, such as an entry that gives a `url` but lacks a `type`, then carries on to a clean exit. The exit alone therefore reveals nothing about the skipped server. The evidence is in the `system/init` event of the `stream-json` output, in two fields called `mcp_servers` and `mcp_server_errors`.